**Why doesn't Brand Voice's enforce-voice command just read `.claude/brand-voice-guidelines.md` relative to the current directory, like most tools would?**

In Claude Cowork, the agent runs from a plugin cache directory. A relative path from the agent's current working directory would therefore point into that cache directory and not into your own folder. For that reason, the `/brand-voice:enforce-voice` command in Tribe AI's Brand Voice plugin explicitly tells Claude not to use such a relative path. Claude is told to look for `.claude/brand-voice-guidelines.md` inside the user's working folder, the folder selected for the session. If no working folder has been set, the command has Claude skip the file lookup.